Declining a proposed addition to the Model Context Protocol (MCP) keeps the door open, whereas accepting it closes the door forever. The asymmetry comes from wide adoption, which makes additions easy and removals nearly impossible, and each addition is something client implementers must pay to support permanently. MCP responds by moving deliberately with a horizon of decades instead of quarters, a design principle known as "stability over velocity."